A data engineer at a clinical laboratory maintains scripts that process patient results. He wants a coding assistant that the lab's Business Associate Agreement (BAA) covers, and the lab prefers that its data not be retained. Claude Code with zero data retention (ZDR) meets both wishes: it is an Eligible Service, a configuration covered under Anthropic's BAA, once the BAA is signed. He can reach it through Claude Enterprise, where ZDR is available for qualified accounts only, or through a first-party (1P) API organization with ZDR. The trade-off is model access. Covered Models, such as Claude Fable 5, require 30-day data retention, so Claude Code with ZDR enabled can't use them unless Anthropic has expressly authorized it for his organization.